`ANTHROPIC_AUTH_TOKEN` holds the short-lived admin token that a platform exports while saving buckets and keys for Enterprise Frontier Safeguards (EFS), a beta feature on Claude Models on Google Cloud (Google managed). Before onboarding the first end customer (a customer to whom the platform serves Claude), remove the variable:

```bash
unset ANTHROPIC_AUTH_TOKEN
```

Also leave the admin profile in the `ant` CLI. For the onboarding calls themselves, sign in with the CLI to your default workspace, or use another credential for onboarding calls.